Having only session transcripts, with no agent memory saved so far, does not rule out a dream in Claude Managed Agents, the research preview job on the Claude API that mines past sessions for insights. The fix is a preliminary step: make a memory store with nothing in it. That blank store then fills the dream's `memory_store` input, next to the `sessions` input listing the session IDs to be read.